A ferry operator's disruption assistant handles bad JSON from Claude Opus 5.6 by checking for `stop_reason: "schema_enforcement_failed"`, the billed 200 returned when structured output never matches the schema. Its second deployment, on Amazon Bedrock, never reaches that branch. Occasional 400s land in the "our request was wrong" log instead.

On Claude Opus 5.6 and Claude Sonnet 5.6, the same schema failure can arrive as an error. Amazon Bedrock returns a 400, or an `error` event on a stream. On a message thread, a stream that has already sent part of the tool call also ends with that `error` event.

In both situations the request is valid. The developer routes these failures to the handler already written for the stop reason: throw the output away, run none of its tool calls, and consider resending, as a new thread when a message thread is involved.